**One setting to see both the reasoning and the status notes?**

*I'm debugging an agent on Claude Opus 5.6 with the Python SDK. I'd like some view of why it chose each tool, plus what it reports along the way. Do I need two options for that?*

A single value handles both. Set `display` to `"summarized"` in the `thinking` parameter:

```python
thinking = {
    "type": "adaptive",
    "display": "summarized",
}
```

Without it, `thinking` blocks from Claude Opus 5.6 are empty by default. With it, you receive summaries of the reasoning and of the progress updates, meaning the longer passages the model writes between tool calls. The two kinds come back mixed together, so don't expect them separated for you. These are summaries rather than the model's original wording, so use them only for display.